**Q: My understanding is that Blast Radius won't stop Claude from editing files, only from running shell commands. Correct? And what if a subagent tries something risky at the same moment?**

Correct. Blast Radius is a Claude Code mod that watches only the Bash tool, so file edits and calls to other tools aren't held.

As for the subagent, the mod holds one command at a time. While one risky command is waiting for your Proceed or Cancel, a second risky call, from a subagent for example, waits until the first is answered. You deal with the held commands one after the other, not in a batch.